**Reading a Notion page's properties versus its body**

A caller that wants the text inside a Notion page has to read the page's block children, because the call that retrieves a page leaves the body out. What that call does supply is metadata and properties, and repeating the `filter_properties` query parameter narrows the response to a chosen subset of properties. In the Notion API reference shipped with the notion plugin's notion-api skill (anthropics/claude-tag-plugins), this retrieval endpoint is `GET /pages/{id}`.